A directory view of a Claude Enterprise (claude.ai) organization, showing members, invites and custom roles, only reads data. In the Claude Admin API, member and invite `GET` requests call for an Enterprise Admin API key with `read:members`, and that scope is accepted for reading custom roles as well. Once the tool begins sending invites or removing people, it is making `POST` and `DELETE` requests to the member and invite endpoints, and the scope for those is `write:members`.